**Sticky routing**

Sticky routing is part of server-side fallback (beta) on the Claude API. Once a fallback model has answered a refused request, later requests for the same conversation that set `fallbacks` go directly to that model. The settings come from the model's entry in `fallbacks`. On those turns, the requested model doesn't run, and nothing is billed for it. The routing is best effort.